On her Linux workstation, a developer of greenhouse-monitoring software installs command-line tools through the Go toolchain, and she wants Claude Platform's `ant` CLI the same way before testing alert wording against the Claude API.

The CLI can be built from source with `go install`. The first thing to check is her Go version, since the build requires Go 1.26.11 or later. The command is:

```bash
go install github.com/anthropics/anthropic-cli/v2/cmd/ant@latest
```

The resulting binary lands in `$(go env GOPATH)/bin`. If that directory is already on her `PATH`, typing `ant` works right away. If it isn't, she adds it:

```bash
export PATH="$PATH:$(go env GOPATH)/bin"
```

After that, `ant auth login` signs her in through the browser. Had her Go been older than 1.26.11, the install script for macOS, Linux and WSL, `curl -fsSL https://platform.claude.com/install/ant.sh | sh`, would have been another route.